Looking at the morning drawing of his shop, a cell supervisor wonders why one press is a bare outline and two lathes are grey. The drawing is the floor view from the `daily-production-report` skill in Claude for Manufacturing.

When a layout is on file, in the `### Floor layout - <site>` section of the plant profile, the skill has Claude draw it from the figures block, the report's list of computed numbers. It computes nothing new for the drawing. The states he sees have fixed meanings:

- A mapping that has not been confirmed is a neutral outline with no figure.
- A machine with no data is grey and is never shown as 0%.
- A machine with data but no computable OEE (the measure reported as availability, performance and quality) is grey, labelled *OEE N/A*, with its reason.